An event-planning company runs a venue-scouting agent on Claude Managed Agents. The agent has an advisor, a second model configured alongside the agent's own, and its `model` object includes `speed: "fast"`. The developer assumes that upgrading to Claude Fable 5.2 means editing one string.

Three things need attention. First, the Claude Fable 5.2 and Claude Mythos 5.2 migration guide is written for Messages API code, so for Claude Managed Agents he follows the separate steps for moving an agent to a new model. Second, the advisor's `model` is another model name to update. It must become `claude-fable-5-2` or `claude-mythos-5-2` when the agent's model changes, because a Claude Fable 5.2 executor (the model doing the agent's work) accepts only those two as its advisor. Third, he removes `speed: "fast"` from the agent's `model` object.